**Q: Our plugin's remote MCP server gets its token from a script. I was going to put `headersHelper` in the plugin's `.mcp.json` for Claude Desktop on 3P. Is that the right place?**

Put it on a managed entry instead. For a server that takes its token from a script, Claude Desktop on 3P (third-party) expects `headersHelper` on an administrator's `managedMcpServers` entry rather than in the plugin's `.mcp.json`. Give that entry a `transport`, the plugin server's `url`, and `headersHelper`. Because the `url` matches, the app uses your entry in place of the plugin's server. Leaving `headersHelper` in `.mcp.json` also breaks a requirement for signing in outside **Code**, and users can see "This connector is provided by a plugin, and you can't sign in to it here."